**When Claude Fable 5.2 refuses up front, should my usage tracker log it as zero?**

Track two things separately, because they follow different rules. A refusal is a response with `stop_reason: "refusal"`, returned when Claude Fable 5.2's safety classifiers decline a request. For rate limits, a refusal that arrives before any output always counts, so your tracker should include it. For billing, no blanket answer exists: the refusal category determines whether such a refusal is charged. Logging every early refusal as zero would therefore understate your rate limit use each time, and it would understate your spend whenever the category is a billed one.